A stdio server's `env:` values, a server's OAuth client secret, and the enterprise identity provider (IdP) client secret all receive the same treatment in MCP Inspector v2. So do client secrets obtained by dynamic registration, their registration access tokens, and IdP session tokens from enterprise-managed authorization. Acquired OAuth access, refresh and ID tokens join them subject to `MCP_INSPECTOR_PERSIST_TOKENS`. The Inspector classes all of these as secrets and keeps them in its secret store, out of `mcp.json`, `client.json` and `oauth.json`.